**`error.details.error_code` in project tags errors**

`error.details.error_code` is the field where many `400` and `403` errors from the Claude Admin API's project tags endpoints (beta) say what went wrong. It sits inside the standard error shape:

```json
{
  "type": "error",
  "error": {
    "type": "invalid_request_error",
    "message": "tags: every key must name a tag key defined in claude.ai's settings",
    "details": {
      "error_code": "unknown_tag_key"
    }
  },
  "request_id": "req_018EeWyXxfu5pfWkrYcMdjWG"
}
```

Most other errors, `404` errors included, have no `details` object, so the field isn't always there to read.